The conditional tool selection pattern inspects metadata first and branches on it. It is part of programmatic tool calling on the Claude API, in which Claude's code calls tools through code execution version `code_execution_20260120` or later. This Python example parses the `get_file_info` result with `json.loads`, then runs `read_full_file` when the size is under 10000 and `read_file_summary` otherwise.

```python
path = "/tmp/example.txt"
file_info = json.loads(await get_file_info({"path": path}))
if file_info["size"] < 10000:
    content = await read_full_file({"path": path})
else:
    content = await read_file_summary({"path": path})
print(content)
```